**How do I see a deployment's schedule details from Terraform with the Anthropic provider?**

Read the `schedule` attribute of the `anthropic_beta_deployment` data source. It contains a nested `cron` object with four read-only attributes: `expression` (the cron expression), `timezone` (an IANA timezone identifier), `last_run_at` (when the most recent scheduled run started) and `upcoming_runs_at` (timestamps of upcoming occurrences). A null `schedule` means the deployment is manual-only, so the example below assumes a deployment that has a schedule.

```hcl
data "anthropic_beta_deployment" "example" {
  deployment_id = var.deployment_id
}

output "cron_expression" {
  value = data.anthropic_beta_deployment.example.schedule.cron.expression
}
```

The same path with `timezone`, `last_run_at` or `upcoming_runs_at` at the end returns the other three values.